Validation of an `mcp_oauth` vault credential is one of the Claude API calls that fail from a `limited` cloud sandbox in Claude Managed Agents (beta). The request returns status 400 with a message that starts with `Requests sent from a sandbox with restricted network access are not allowed to validate a credential.` The error comes from the Claude API, so adding hostnames to `allowed_hosts` does not help. Run the validation request from outside the sandbox.